Why would a Claude API token show its old permissions right after the profile's configuration was changed? In the `ant` CLI, OAuth scopes are requested at the moment of login and remain stored on the profile afterwards. Rewriting the stored value does nothing to credentials issued earlier, and only a fresh login applies it. The config key involved is `scope`, which `ant profile set` accepts, and its login-time counterpart is the `--scope` flag. After editing a profile called `default`, finish with:

```sh
ant auth login --profile default
```